**If I never give a minimum cash threshold, I assume the alts brief just skips the capital-call cash check?**

It doesn't skip it. The cash flag in the alts-brief skill, from Anthropic's Claude for Financial Advisors plugin, compares known or expected near-term capital calls with the household's current cash balance, shows the comparison, and flags calls that would draw cash below a reasonable buffer. When the advisor has given no threshold, Claude is told to make the flag anyway: state the buffer it assumed as a figure, measure the calls against that figure, and ask for the advisor's own threshold in the close of the brief. The skill says a missing threshold never means the flag is skipped or made against no buffer.